# Troubleshooting campaign briefs in Claude Cowork

**The Marketing plugin can't be added.**
Where an admin manages plugins, the Marketing plugin may not be available yet. Skip it. Building a campaign brief does not depend on the plugin, and an ordinary prompt asking Claude to turn the strategy notes into a brief and a kickoff deck works without it.

**Headlines and copy sound like a template.**
Check that the brand guidelines file is in the working folder, which is the folder on your computer that Claude has been given access to. Then include "consistent with our brand guidelines" in the prompt. That phrase directs Claude to the file, so the writing comes back in your brand's voice.

**The draft is acceptable but could be stronger.**
Give Claude something to imitate by dropping an example you like into the working folder; Claude matches the example's structure and voice. Alternatively, add "draft three versions with different angles" to the prompt, then select the best result or mix lines from all three.

**A scheduled task couldn't reach the Campaigns folder.**
Suppose you created this task by asking Claude (opening Scheduled in the sidebar is the other way), where `/campaign-brief` is a custom skill you saved earlier:

```
Set up a scheduled task for weekdays at 9 am: check Campaigns for new strategy-notes files and run /campaign-brief on each one, writing the brief and kickoff deck to a subfolder named for the campaign.
```

Claude can access a folder on your computer during a scheduled task only while the computer is on and awake and the Claude desktop app is open. Leave it in that state for the 9 am run.